**Design note: what each part of a Claude Code monitoring pipeline contains**

This note describes an OpenTelemetry (OTel) pipeline for a team that runs Claude Code on Amazon Bedrock and wants full-length API bodies for debugging.

**Body storage.** The design sets `OTEL_LOG_RAW_API_BODIES=file:<dir>` in place of `=1`. The `=1` value puts each payload in the `body` attribute of a log event and truncates it at the content limit, 60 KB by default. The file form keeps bodies whole, and the events carry a `body_ref` path. The directory then holds three kinds of file:

| File | Contents |
|---|---|
| `.request.json` | An untruncated Messages API request body |
| `.response.json` | An untruncated response body |
| `index.jsonl` | One appended line per logged response, without message content |

The bodies can contain the full conversation history, including the system prompt, earlier turns and tool results, although Claude Code always redacts extended-thinking content. A log collector or sidecar ships the directory, outside the telemetry stream. The variable must come from the shell, user settings or managed settings, since project and local settings are ignored for it.

**Machine identity.** The pipeline leaves `OTEL_RESOURCE_INCLUDE_HOST` unset, which is the default, because debugging API bodies doesn't call for it. Setting it to `1` would add `host.name` and `host.id` as resource attributes. The first often contains a person's name, and the second is a lasting identifier for the machine.

**Platform reference.** For Bedrock-specific usage monitoring, the team follows `assets/docs/MONITORING.md` in `aws-solutions-library-samples/guidance-for-claude-code-with-amazon-bedrock` on GitHub, the guide titled "Claude Code Monitoring Implementation (Amazon Bedrock)".